`admin_connector_request_resolved` is an activity type in the Claude Compliance API feed, which `GET /v1/compliance/activities` returns. It records that an admin approved or dismissed pending requests from members to enable an MCP (Model Context Protocol) connector. Three fields are specific to it: `decision`, which is `"approved"`, `"dismissed"` or `"unspecified"`; `mcp_server_id`, a string; and `resolved_count`, a number.

```
GET /v1/compliance/activities?activity_types[]=admin_connector_request_resolved
```